The `description` field of a Claude Code skill is what Claude relies on to decide whether the skill should be used. A skill is a folder of task instructions defined in a `SKILL.md` file. Claude reads your request, compares it with the descriptions of all available skills, and activates those that match. Asking Claude to review a PR, for instance, leads it to the skill whose description covers pull request review.